**Q: New to OIDC here. I'm filling in the identity provider block for Claude Desktop on 3P. Which field can't I skip, and what kind of app registration does it refer to?**

The attribute marked required in the `inferenceIdpOidc` object of Claude Desktop on third-party (3P) is `clientId`, a string. It holds the OAuth client ID of the app registration that you create for the desktop app at your identity provider. That registration is a public client that uses PKCE.

You also have to tell the app where the provider is, with either `issuer` or the pair `authorizationUrl` and `tokenUrl`. The object has been available since version 2.7032.0 and is read when `inferenceCredentialKind` is `external-idp`.